**`Marketplace "<name>" is not in the allowed marketplace list`**

The **Errors** tab of Claude Code's `/plugin` panel shows this line, or `Marketplace "<name>" is blocked by enterprise policy`, for a marketplace (plugin catalog) that you already have registered. The managed settings that block adding a source also apply at load time. Either the `strictKnownMarketplaces` allowlist doesn't include this marketplace or the `blockedMarketplaces` blocklist names it, so Claude Code didn't load one or more of its plugins.